A junior analyst asked Claude for returns on two stocks, and his manager then wanted growth figures, valuation and analyst opinion as well. One fuller retrieval prompt in Claude's portfolio performance review workflow covers all four kinds of data: performance metrics, valuation multiples, fundamental growth indicators and forward-looking analyst sentiment. With the FactSet integration enabled in Claude (a provider's data may need its own subscription or API key), he sends:

```
Using FactSet, retrieve the following for my technology holdings (MSFT, AAPL): total returns for 1-month, 3-month, YTD and 1-year periods, current price and 52-week high/low, latest quarterly revenue and earnings with year-over-year growth rates, forward P/E ratios and consensus analyst ratings, and any recent earnings surprises.
```

YTD means year to date, and P/E is the price-to-earnings ratio.